The judge in the Claude Code Migration Kit is the inherited test suite or portable parity harness that decides whether a port matches the original's behavior. In either form, the old code serves as the executable spec, and the judge is validated against deliberately broken code before it is trusted. It runs for the whole migration, and the kit's README puts the instruction in bold: "Keep it running until the end."